**`/claude-api preserved-thinking-migration`: start and finish**

`/claude-api preserved-thinking-migration` takes a Claude API harness that already exists through four activities: scan, measure, fix and re-measure. Its subject is preserved thinking, the check on models such as Opus 5.5 and Claude Fable 5.1 that replayed `thinking` blocks match their conversation. Step 0 establishes the scope, the quality bar and a baseline. Step 4 closes the workflow with two deliverables, namely the break profile and the changes.